**Two settings lost in one swap: a style rule and an effort level**

Midway through a coding session, an application sends Claude a `role: "system"` message that asks for terse commit messages and sets a per-message effort level. After the history is exchanged for a summary, neither setting is in force. Effort reverts to the top-level `output_config.effort` of the request, or to the model's default when none is given, until another message sets a level. The cause is on-demand compaction, a beta Claude API feature, which summarizes system messages inside the range like any others.